An engineer turned clinical lead is planning a trial of an implant. He searches the rules for medical equipment for official wording on what makes a harm grave, and finds nothing to copy.

The NIH/FDA protocol template in the clinical-trial-protocol skill, part of Anthropic's anthropics/healthcare GitHub repository, explains why in Section 8.3.2: the device regulations contain no definition of a serious adverse event (SAE). The template's example SAE text comes from the drug regulations, 21 CFR 312.32(a). Investigators of device studies should therefore develop an appropriate definition for their own study. That definition could include an unanticipated adverse device effect, the term defined in 21 CFR 812.3(s), but the template cautions that an SAE is broader than that definition. He writes a definition suited to the implant instead of treating the 812.3(s) term as the whole of it.